Claude Mythos Preview (`claude-mythos-preview`) has the narrowest task budget coverage of any supported model, since only the Claude API lists it. Task budgets are a Messages API beta, enabled by `task-budgets-2026-03-13`, that give the model an advisory token total for an agentic loop. This one model accounts for the whole difference between the Claude API's 15 models and the 14 shared by Claude Models on Google Cloud (Anthropic managed and Google managed) and Microsoft Foundry (hosted on Anthropic).